The brand-review skill in Anthropic's Marketing plugin recommends maintaining a list of preferred terms together with their incorrect alternatives. Three entries in its own list concern verbs written as two words: "sign up", "log in" and "set up". The skill explains that "signup" is the noun form, and that "login" and "setup" are the noun/adjective forms, so the one-word spellings are incorrect as verbs.